**I was going to have Claude put a little emoji next to the DeFi position tokens in the TRES balance validation report. That's fine, right?**

No. The tres-asset-balance-validation skill in the TRES Finance plugin for Claude Code tells Claude not to use emojis or inline SVGs, because they may not render in all viewers, and to use pure CSS shapes only. Every DeFi position asset row must carry a purple dot next to the asset name so that positions are instantly recognizable. The dot is an 8px CSS circle in `#a855f7`:

```html
<span style="display:inline-block;width:8px;height:8px;background:#a855f7;border-radius:50%;margin-right:6px;vertical-align:middle;"></span>
```